**Q: What do the cash flow lines from a filing turn into in the model? Especially the working capital and financing ones.**

According to the SEC filings reference in Anthropic's 3-statement-model skill (model-builder plugin, anthropics/financial-services), the changes in accounts receivable, inventories and accounts payable become ΔAR, ΔInventory and ΔAP, where Δ marks a change. On the financing side, Proceeds from issuance of common stock becomes Equity Issuance, Proceeds from or Repayments of debt go into Debt activity, and Dividends paid becomes Dividends. The remaining lines taken from the Consolidated Statements of Cash Flows are Net income (Net Income), Depreciation and amortization (D&A) and Capital expenditures (CapEx).